"Your receipt from Anthropic" is the subject line to search for when looking for a past Claude invoice in an email inbox. For Claude Pro, Max, and Ultra plans purchased on the web, Anthropic automatically emails the invoice to the billing email address after each charge. Subscriptions bought through Claude for iOS or Claude for Android are the exception, since their receipts are in the app store account.